# How to set up repositories and context in a Claude Security project

These steps apply to Claude Security, the vulnerability scanning capability that is in beta on Enterprise plans. A project groups the repositories that Claude analyzes together.

1. **Check sizes first.** A repository over 50 GB is not supported, so confirm that each candidate is within that limit.

2. **Choose no more than eight repositories.** Eight is the maximum per project, and the project's Resources tab is where you manage them.

3. **Decide the role of each one.** An in-scope repository is scanned and its findings are reported. A context-only repository is read during scans, but Claude reports no findings in it. Marking a repository as context only does not free a slot, because both kinds count toward the eight.

4. **Narrow large repositories.** For a monorepo or any very large repository, set a folder scope instead of scanning everything, and exclude the folders that need no coverage. The rest of the codebase remains available, and Claude can pull context from it when the analysis calls for that.

5. **Describe your environment.** The threat model is the project's record of how the code is deployed, who can reach it and which risks you have accepted. On the Resources tab, edit it and add documents such as architecture docs. Claude draws on both when it decides what to flag and how to rate it.

The last step affects the ratings that you see later. Claude sets the severity of every finding against the project's threat model, and your team can edit and correct that model.